**Images returned by MCP tools in the beta Messages API**

An image returned by an MCP tool is represented in the Claude Platform's beta Messages API as a `BetaMCPToolResultImageBlock`. Such an image may be left out, and in that case its position is filled by a `text` block. MCP tool result content therefore comes in two forms, the image block or a `BetaTextBlock`, and the union covering both is called `BetaMCPToolResultContent`.

```
BetaMCPToolResultContent
  BetaMCPToolResultImageBlock
  BetaTextBlock
```